**invoice-chase: which invoice number goes in an Airwallex reminder**

The invoice-chase skill, part of Anthropic's small-business plugin, tells Claude never to put Airwallex's own number in a reminder as the invoice number. Airwallex assigns its own identifiers in the style `INV-XXXX-0002`, and they differ from the numbers in the business's ledger. The skill's reason for the rule is that the customer's copy of the invoice carries the ledger number.